**The URL rule for an MCPB `identifier`**

The `identifier` of an MCPB package, a release artifact listed in an MCP Registry `server.json` with `"registryType": "mcpb"`, is a URL that must contain the string "mcp". Two places can supply it: the `.mcpb` file extension or the repository name. The registry, currently in preview, applies this rule as part of verification. The URL below qualifies through both its repository name and its extension:

```json
"identifier": "https://github.com/username/image-processor-mcp/releases/download/v1.0.0/image-processor.mcpb"
```